Before creating any customer records, a developer at a podcast-editing startup tries to reserve a workspace for its first large client. The checkbox for that isn't on the page.

He is preparing to offer Enterprise Frontier Safeguards (EFS) on Claude Platform, and the order of steps is the cause. The Claude Console checkbox **Use this workspace exclusively for one of your customers** needs at least one user profile to exist. He should create the customer's user profile first, then look again. If the checkbox is still missing, his Anthropic account team is the place to ask.

Two other Console controls can be absent during the same setup. If **Add user profile** is missing, create the user profile with the API. If **Configure** is missing on the **Programs** page, check your access to EFS.